Cost class is the first thing a preserved-thinking severity tier tells you. Preserved thinking is the Claude API check, on models such as Claude Fable 5.2 and Claude Haiku 5.5, that a replayed `thinking` block still matches the system prompt, tools and messages that preceded it. Causes in Tier 0 (fine), Tier 1 (accidental) and Tier 2 (fixable) are one-time fixes: once the fix is applied, the harness stops breaking. Causes in Tier 3 (recurring) and Tier 4 (stop) keep costing on every conversation that reaches them, so they are the ones to measure before deciding.